**Our nightly backfill goes from near-zero to heavy Claude API traffic in minutes. Old runbook says to expect `overloaded_error`, but the logs show `rate_limit_error`. Which is right?**

Your logs match the newer behavior. A release note dated August 11, 2025 said that some customers might encounter 429 (`rate_limit_error`) errors following a sharp increase in API usage, because of acceleration limits on the Claude API. Before that, similar scenarios produced 529 (`overloaded_error`) errors, which is probably what the runbook's author saw. A sudden jump like your backfill is the kind of sharp increase the note described, so update the runbook to list 429 for this case. The wording was "some customers might," so it wasn't stated as certain for every spike.